**A chart tool whose pictures need to come through**

Diego connected Claude to an outside tool server that draws sales charts. His PHP code joins everything the tool returns into a single string, and he wants the pictures to come back as well.

The feature is images in MCP (Model Context Protocol) tool results, added in version 1.23.0 of the Anthropic PHP SDK (2026-12-18). To use it, Diego sends the beta header `mcp-client-2026-11-21` in place of earlier MCP beta headers.

His string-joining code needs a change too. In the beta types, the items of `mcp_tool_result` content became text or image blocks. Code that assumes text has to check each item's type, so Diego's loop now looks at the type first, appends the text blocks to his string, and handles image blocks on a separate path.